**Q: The quantities in my TRES Finance Cost Basis Stack Per Wallet export don't match the Assets UI. That means something is broken, right?**

Not by itself. The catalog in the `tres-report-advisor` skill of the TRES Finance plugin for Claude Code says that the quantities may differ from the Assets UI and that this is expected. Cost Basis Stack Per Wallet shows individual tax lots, not the current wallet balance. The report (API type `COST_BASIS_STACK_PER_ACCOUNT`, category Cost Basis Reports) has one raw_data tab of 22 columns. Among them are Purchase Date, Purchase Price ($), Remaining Quantity (T), Original Quantity (T), Unrealized Gain ($), Impairment ($), Fair Value ($) and Cost Basis Method, with T marking token units.